Remember is a plugin listed on the Claude marketplace at claude.com/marketplace/plugins/remember. Its listing describes it as "Continuous memory for Claude Code." The plugin extracts conversations from Claude Code sessions, summarizes them and compresses them into tiered daily logs, meaning logs organized in levels that separate recent material from older material. Those logs are the record that later sessions draw on.